Start from the cloud provider that serves Claude for your project, then read across to find the class and the install command in the Anthropic Python SDK. Amazon Bedrock has two classes that share one extra, Google Cloud has two offerings with separate extras, and Microsoft Foundry needs no extra dependencies.

| Provider | Client class | Extra dependencies |
| --- | --- | --- |
| Microsoft Foundry | `AnthropicFoundry` | None |
| Claude Platform on AWS | `AnthropicAWS` (beta) | `pip install "anthropic[aws]"` |
| Amazon Bedrock | `AnthropicBedrockMantle`, `AnthropicBedrock` | `pip install "anthropic[bedrock]"` |
| Claude Models on Google Cloud (Anthropic managed) | `AnthropicGoogleCloud` (beta) | `pip install "anthropic[google_cloud]"` |
| Claude Models on Google Cloud (Google managed) | `AnthropicVertex` | `pip install "anthropic[vertex]"` |